**Identifier reference: session tool runner, Go SDK, Claude Managed Agents (beta)**

These names appear when a Go program lets the SDK execute custom tools for a Managed Agents session. A custom tool is one whose calls your application carries out.

| Identifier | Role |
|---|---|
| `client.Beta.Sessions.Events.NewToolRunner` | Creates the runner from a context, a session ID and options. The runner executes allowed calls, returns their results to the session and re-establishes its connection without help. |
| `anthropic.SessionToolRunnerOptions` | The options struct passed as the third argument. |
| `Tools` | A `[]anthropic.BetaTool` listing the custom tools to run. |
| `MaxIdle` | Set to `anthropic.Ptr(time.Duration(0))`, it turns the idle timeout off. |
| `toolrunner.NewBetaToolFromJSONSchema` | Builds each `anthropic.BetaTool`. The tool's name must equal its name on the agent. |
| `runner.All()` | The iterator that the program ranges over; each step may carry an error. |
| `anthropic.ErrSessionTerminated` | The one error that the loop tolerates, tested with `errors.Is`. |
| `runner.Close()` | Deferred right after the runner is created. |

Put together, with `lookupOrder` standing for a tool built by `toolrunner.NewBetaToolFromJSONSchema` and `runCtx` for the context shared with your event loop:

```go
runner := client.Beta.Sessions.Events.NewToolRunner(runCtx, session.ID, anthropic.SessionToolRunnerOptions{
    Tools:   []anthropic.BetaTool{lookupOrder},
    MaxIdle: anthropic.Ptr(time.Duration(0)),
})
defer runner.Close()
for _, err := range runner.All() {
    if err != nil && !errors.Is(err, anthropic.ErrSessionTerminated) {
        panic(err)
    }
}
```

**Version warning.** Run this only on the latest release of `github.com/anthropics/anthropic-sdk-go/v2`. In older versions the runner can go ahead with a custom tool call even though the call was denied.